OpenTelemetry is one of the ways a Claude Enterprise organization can get Claude data into its own tools. With it, the organization streams Claude Cowork events into the observability tools it already uses. For each request, the events include the model, the token counts, the estimated cost, and the duration.